**Q: If I say yes to the current-against-proposed comparison, I take it that also counts as my OK to save something on the platform, with no second prompt?**

Yes. In the portfolio-rebalance-review skill of Claude for Financial Advisors, the offer made in Step 6 says that the comparison saves a portfolio, so accepting it is the advisor's agreement and Claude is told not to ask again. The save is needed because the platform's performance comparison reads saved portfolios. Step 4b saves the proposed book as a household under this name:

```
"{Household Name} — Rebalance Review {YYYY-MM-DD} (Proposed)"
```

It is built from Step 4's post-trade weights, and it carries forward the proxy and exclusion decisions the advisor already made rather than asking for them again.